Why did a Claude Managed Agents agent run a `bash` command without pausing for anyone? When no permission policy has been chosen, the built-in agent toolset executes its tools automatically. Custom tools have the same default, and since your application is the one that runs them, their calls show up there already marked `allow`. MCP toolsets differ, defaulting to `always_ask`. The policy behind the automatic execution is `always_allow`.